A network administrator sees Model Context Protocol (MCP) traffic crossing her proxy with tool arguments copied into headers. She wants a precise list of the characters that belong in those values before she reports a misbehaving client to its developers.

SEP-2243 (created 2026-02-04, Final), which standardizes HTTP headers for MCP's Streamable HTTP transport, takes its rule from RFC 9110. A header field value may consist only of visible ASCII characters (0x21-0x7E), space (0x20) and horizontal tab (0x09). Four things are explicitly prohibited:

- carriage return (`\r`, 0x0D)
- line feed (`\n`, 0x0A)
- the null character (`\0`, 0x00)
- anything outside the ASCII range (> 0x7F)

A client whose `Mcp-Param-{Name}` header, the mirror of a tool parameter, carries any of these raw should have Base64-encoded the value. The SEP is a historical record, and the current MCP specification holds the authoritative requirements.